Finding and fixing a software bug systematically can be organized as a sequence of four steps: reproduce, isolate, diagnose, fix. Anthropic's knowledge-work-plugins GitHub repository packages that sequence as a structured debugging session inside its Engineering plugin. The skill that runs the session is named `debug`, and a user starts it with the slash command `/debug`.